**Image previews crowd the terminal**

Marta builds marketing sites and works through many screenshots with Claude Code in the Kitty terminal. She uses fullscreen rendering on a small laptop display, and the little picture previews take up room that she would rather give to text.

Claude Code has an environment variable for this: `CLAUDE_CODE_IMAGE_THUMBNAILS`. A value of `0` hides image thumbnails in fullscreen rendering, and a value of `1` shows them. The variable covers the Ghostty and Kitty terminals and requires Claude Code v2.1.346 or later.

Marta sets it in her shell before launching:

```bash
export CLAUDE_CODE_IMAGE_THUMBNAILS="0"
claude
```

A shell variable lasts for that terminal session. To keep the choice for every session, she adds the `export` line to `~/.zshrc`. When she moves to a large monitor and wants the previews visible, she changes the value to `1`.